The General Translation connector gives Claude the means to build and edit what General Translation calls context: the material that guides translations. That context consists of glossaries, term translations and custom instructions. Tools in the connector's list that relate to it include `create_context_group`, `assign_context_group`, `generate_project_context`, `import_context_content` and `export_context_content`. General Translation is an AI localization platform for software teams.